**Q: Where do I check what an agent made in Webflow, and can I jump in myself?**

Check it in Webflow's visual editor. Anything an agent builds through Webflow MCP, which connects Claude directly to Webflow, opens there, and you review and adjust it before publishing. You can also take over by hand at any time by opening the same editor. A typical sequence runs as follows: you describe a page in plain language, the agent builds it, you look it over in the visual editor, you change whatever needs changing, and publishing comes after that review.